An in-store kiosk assistant built on the Claude API has a response-time goal set by the retailer. After testing, the developer writes "this setup was fastest" and sends it off. The retailer replies with two questions: were any others just as good, and does it hit the goal?

The report from a measured latency search answers both. The search yields two results, the fastest eligible configuration at no more than today's cost per task and the fastest within the cost limit. A configuration is a model, effort and thinking setting, carrying a combination of other changes.

For each result, the developer lists its tied set, with ties settled by a decision rule written down after the baseline run. Because a target was given, she also states whether each result meets it. The retailer makes the decision and may choose another configuration.